A platform engineer has been emailing a JSON snippet to forty developers, asking each to paste it into their Claude Code settings so that a shared check runs automatically. Some worry that adopting it will replace the automations they wrote for themselves.

Packaging the check in a Claude Code plugin fits better. A plugin defines its hooks, the handlers that run automatically at lifecycle events, in the file `hooks/hooks.json`. That file may carry a top-level `description` field, which is optional, next to the `hooks` object; `"description": "Automatic code formatting"` is a typical value.

When a developer enables the plugin, its hooks merge with that developer's user hooks and project hooks. The engineer maintains one file inside the plugin, and personal and project automations stay in place alongside it.